In some Claude Code terminal sessions running in fullscreen mode, `/plan` puts Claude's plan in a sidebar that accepts your comments. A built-in mod, an event-handling plugin included with Claude Code, has taken over the command in those sessions. Anyone who prefers plan mode can get it by running `/plugin` and disabling that mod, which is named `cc-plugin-plan`.